**Q: I ran `claude-security --tui` and got scrolling text instead of the full-screen view. What went wrong?**

Look for a message first. If Claude Security printed "The full-screen view is off", then Node.js is missing or too old, the plugin's path has a `*`, or the view stopped on an error. The scan continues, but a single `Ctrl+C` now stops it. Check `node --version` and the plugin's path before the next scan.

Text with no message has other causes: output is a pipe or a file, input is one (with `--yes`), or `TERM` is `dumb` or, on Linux, not set. Use no pipe and no redirect, and on Linux run:

```
export TERM=xterm-256color
```